**Q: Am I right that at Anthropic, fixing the analytics agent after a stakeholder correction mostly comes down to editing a markdown file?**

Yes. Anthropic's data team, writing in June 2026 about self-service analytics with Claude, calls the fix path "deliberately boring" and gives it as three steps: edit a markdown file, merge, auto-sync everywhere. The reason for keeping it that way is so that a domain owner doesn't spend too much time on the task. Some of the work is already done when the owner sees it, because a scheduled agent scans stakeholder channels for corrections, drafts a one-line fix to the relevant reference doc, and opens a PR tagged to that domain owner.